Choosing between the Anthropic managed and Google managed variants of Claude Models on Google Cloud makes no difference for an interface that shows progress lines while Claude reasons. Each variant supports them in beta on the Messages API, with the model availability given as "All models", and Microsoft Foundry has an identical listing. These progress lines are called thinking titles. Their beta header, sent on each streamed request, is `thinking-display-titles-2026-12-01`.